A game developer hears from his studio's admin that old inactive sessions may soon be cleared. He has edits he never committed in a working folder, plus uploaded files in several tasks, and he asks what exactly would vanish.

His studio uses Claude Desktop on a third-party cloud, where Suspend session deletion (`sessionRetentionHold`) stops working on December 17, 2026. If the admin doesn't act before 12 pm PT that day, the idle sessions the setting kept are deleted for good. Chats go with their files. Cowork tasks go with their uploads and outputs. Code sessions go with their conversation. Three things stay: uncommitted work in a chosen folder, projects, and memory. So his uncommitted edits in the chosen folder survive, while the uploads in idle Cowork tasks would not.